Priya, who manages a small yoga studio, has a one-page note that says only "calm, sage green, clean font." She wants Claude to design her cards and flyers and wonders what else the note should contain so that every piece looks related.

What she is building is a brand guidelines document, the file that tells Claude the specific details needed for visual consistency. It can include four kinds of information:

- **Typography choices:** fonts, sizes and weights.
- **Color palette:** hex codes, plus when to use each color.
- **Spacing rules:** margins, padding and hierarchy.
- **Aesthetic direction:** mood, style and design principles.

Priya replaces "sage green" with its hex code and a note on where it appears, names her fonts with their sizes and weights, and writes down her margins. She then uploads the document when she asks Claude for materials.